**Checking an endpoint at setup and checking every request**

An app that receives Zoom webhooks has two things to establish: that its endpoint is verified when it is set up, and that each incoming webhook request is authentic. Zoom has a mechanism for each, according to the partner-built Zoom plugin for Claude in the anthropics/knowledge-work-plugins repository on GitHub. Verifying the endpoint during setup is called URL validation. Verifying individual webhook requests is done through the request signature. Both are described in the plugin's file `skills/webhooks/references/verification.md`.